**Spend caps on the Billing page**

Spend caps currently set on an organization are listed on the Claude for government Billing page. The tenant administrator sets them, and they cannot be changed on that page. A cap of $0 pauses the organization's spending from the billing account, which is the funding pool that pays for one or more organizations in the tenant. Owners with questions about a cap contact their tenant administrators.